**Q: A coworker said we could point Claude Code at "Mantle" instead of regular Bedrock. Is that a separate service? Do I need new credentials?**

It isn't a separate service, and your credentials carry over. Mantle is an endpoint within Amazon Bedrock. It serves Claude models through the native Anthropic API shape, whereas the usual Bedrock route goes through the Amazon Bedrock Invoke API.

For authentication, Claude Code reuses what you already have for Bedrock: the same AWS credentials and the same `awsAuthRefresh` configuration, which is the setting Claude Code re-runs when it finds your AWS credentials expired. Permissions are a different matter. Mantle's IAM actions sit under their own `bedrock-mantle:` prefix, so the identity behind those credentials needs those actions granted as well.